**What the Owner does during a CA switch on a Claude Enterprise MCP tunnel**

Moving a Claude Enterprise MCP tunnel to a certificate authority (CA) that setup added takes two people's access: an operator who runs commands on the install, and an Owner (Owner or Primary Owner) who opens the tunnel's page from **Organization settings > Tunnels** in claude.ai. This note lists the Owner's four tasks. For a research preview tunnel, it applies only on release 3.0.0 or later.

**Spot the loss.** Look under **Certificates** after setup runs. If the install was working earlier and setup has added a CA, the stored CA is gone, and the operator should switch the install to the new one.

**Compare fingerprints.** After the install serves the new certificate, the operator prints its CA fingerprint. Hold it against the CA that setup added. If the two differ, revoke nothing; the operator replaces the CA that setup created.

**Revoke the old CA, after the test.** With matching fingerprints, the operator waits until no old pod is left on Helm, or until each added host has the new server certificate on Docker Compose, and then tests the tunnel with a tool call. When that passes, ask for the list of CAs in use across every install of the tunnel, built with the procedure for revoking an unused certificate. The unrevoked CA that is absent from the list is the old one. If every CA is on the list, revoke nothing. Revoking a CA makes requests fail immediately on any install still using it.

**Revoke setup tokens.** Under **Setup tokens**, revoke each token that was obtained for this install, unless it is revoked already. On Helm, remind the operator to delete any `tunnel-setup` Secret.